**Picking a host for my MCP server. It runs on the MCP Python SDK over Streamable HTTP. What does the hosting service need to do, and which port do I give it?**

Choose a hosting service that handles HTTPS, since the Claude app needs a public HTTPS URL. The service receives each request and forwards it to the port your MCP server listens on. In the MCP Python SDK that port is 8000 by default, so enter 8000 in the service's settings. That number belongs in the hosting settings and not in the URL you give the Claude app, which connects only on the standard HTTPS port, as in `https://rooms.example.com/mcp`. The SDK's deployment guide covers the remaining settings.